A follow-up request is how a Claude Message Batch result with `stop_reason: "pause_turn"`, an incomplete turn, gets continued. It submits the paused assistant content exactly as the `pause_turn` continuation pattern prescribes, and it can go out either in another batch or as a synchronous Messages API call. One exception applies. If the original request enabled Resumable Messages, which are in beta, the continuation belongs in a later batch and must send the result's resumption token along with the paused content.